**Q: Surely only the client that displayed the approval prompt can approve a Managed Agents tool call? I figured approvals were tied to my process.**

They aren't. Anthropic's TypeScript reference custom tool loop for Claude Managed Agents (`client.beta.sessions`) treats the first processed `user.tool_confirmation` event for a call as the decision, regardless of who sent it:

```typescript
{ type: "user.tool_confirmation", tool_use_id: call.id, result: "allow" }
```

That design lets another client approve the call, or an earlier run of your own process. It has a security side too. A script that can use an API key, a Claude API access token or a self-hosted worker's cloud credentials can approve its own call by the same route. Keep all three kinds of credentials out of the script's reach.